**Scheduling a launch: the stages of connector sign-up and who controls each**

A team planning dates for sign-up from your connector needs to separate its own work from Anthropic's. The feature shows a **Continue with Claude** dialog box to people who add a connector in Claude. It remains off for a listing until the developer asks for it and Anthropic has reviewed the connector. Because Signing in with Claude is a prerelease Beta Service, its endpoints, parameters, and behavior can change, and it might not be suitable for production use.

**Stage 1, your team: build.** Set up the feature and check the result on your test server.

**Stage 2, your team: deploy and test.** Push the changes to the authorization server that your listing uses, then test on the connector's test page on claude.ai. From here on, the relevant OAuth app is the one your live server uses, not your test app.

**Stage 3, your team: request the review.** In the Claude Console, switch to the organization's default workspace, since a request from any other workspace fails. On the app's **Settings** tab, click **Submit for review** under **Connectors** and select up to 10 connectors whose servers use this app's client ID. The Console might let you submit connectors together with the app's own review. Some changes and data settings block or cancel a request.

**Stage 4, Anthropic: review and turn on.** Watch the **Sign-up with Claude** column in the connector's row.

**Stage 5, shared: rollout.** When the column reads **Live**, allow about 2 hours for the dialog box to reach users. Have someone ready to test from the listing the moment it appears.

**Rollback.** Turning the dialog box off means contacting Anthropic support, and it also takes about 2 hours.